An error at the moment a rate limit increase request is sent from the Claude Console points either to the organization's setup or to a permission gap. On Claude Platform on AWS, organizations with HIPAA readiness, Zero Data Retention (ZDR), or customer-managed encryption keys (CMEK) can't use the form even with both required IAM actions (the list action and the create action), so their route is Anthropic support (support.claude.com) or their Anthropic account representative, supplied with the same details. For other organizations, the permission whose absence makes **Request higher limits** fail on sending is `aws-external-anthropic:CreateAccountRateLimitIncreaseRequest`.